A game studio runs its Claude agents through Google Cloud, and Malik, its DevOps engineer, has been asked to clear completed memory-cleanup jobs from the team's list. He is signed in with gcloud and can't see where his project and workspace fit into the request.

For Google Cloud (Anthropic managed), both go in the URL. The job is a dream, an asynchronous job that reorganizes a memory store, and the research-preview Dreams API archives it like this:

```bash
curl https://claude.googleapis.com/v1/projects/$ANTHROPIC_GOOGLE_CLOUD_PROJECT/locations/global/workspaces/$ANTHROPIC_GOOGLE_CLOUD_WORKSPACE_ID/invoke/v1/dreams/$DREAM_ID/archive \
    -X POST \
    -H 'Content-Length: 0' \
    -H 'anthropic-version: 2026-10-21' \
    -H 'anthropic-beta: dreaming-2026-04-21' \
    -H "Authorization: Bearer $(gcloud auth application-default print-access-token)"
```

The bearer token comes from `gcloud auth application-default print-access-token`, the location segment is `global`, and the body is empty. Malik's `completed` dreams are eligible, along with `failed` and `canceled` ones. Once archived they leave the default list for good but can still be fetched by ID.